`pyproject.toml`, `requirements*.txt`, `setup.py`, `setup.cfg`, `Pipfile`, `uv.lock` and `poetry.lock` are the dependency manifests and lockfiles involved in upgrading the `anthropic` Python SDK from 0.x to 1.x. When such files sit at the project root, they are part of the upgrade whenever any code under them is. The `anthropic` requirement declared in the manifests shows which version the project currently asks for.